A support lead types one word into a Slack search to find complaints about refunds and gets hundreds of hits. His colleague, looking for a rare billing error, gets none. Both want to know how to adjust.

The slack-search skill, part of the partner-built Slack plugin in anthropics/knowledge-work-plugins, recommends starting broad and then narrowing, in three steps. The search begins with a simple keyword or a natural language question. If there are too many results, filters are added: `in:` for a location such as a channel, `from:` for a person, and date ranges. If there are too few results, filters are removed and synonyms or related terms are tried.

The lead would add something like `in:channel-name` or a date range to his refund query. His colleague would drop any filters and try other words for the same error.